# How to review a member's plugin publish request in Claude

On Claude Team and Enterprise plans, a member who wants to put a plugin in the organization's library submits a publish request when the organization's **Publishing** setting is **Requires review**. This guide is for the person who handles that request.

**Before you start.** You must be an Owner or Primary Owner. On Enterprise, a custom role that includes managing the organization's libraries also lets you review. A request that you submitted yourself has to be reviewed by someone else.

1. **Find the request.** Go to **Requests** in **Organization settings**, where requests to publish wait.
2. **Open it.** Read what the member submitted.
3. **Check for overlap.** A pending request that resembles other items in your organization carries the tag **Possible duplicate**. Its review page lists as many as three similar items, and each one has a **Compare** link.
4. **Select Approve or Deny.** **Approve** can't be selected while the request's security scan is still pending. It also can't be selected when the scan failed or couldn't run.
5. **Finish the decision.**
   * After approving, choose the plugin's availability, which determines whether it is hidden, available for members to install, installed for everyone, or required.
   * After denying, enter a reason. The member reads it on their plugin's page.

A denial closes that particular request. The member can revise the plugin and submit a new request, so a reason that names what to change is useful to them.